The maintainer of an in-house code-review bot on Azure prefers a terminal to portal clicks. She needs something in her company's directory that the bot can ask tokens for before it can sign in to the Claude API.

Workload Identity Federation (WIF) with Microsoft Entra ID calls this the token audience: an app registration representing the Claude API. Three Azure CLI commands create it:

```bash
APP_ID=$(az ad app create --display-name claude-api-federation --query appId -o tsv)

az ad app update --id "$APP_ID" \
  --identifier-uris "api://$APP_ID" \
  --set api.requestedAccessTokenVersion=2

az ad sp create --id "$APP_ID"
```

The first command creates the registration and stores its ID. The second sets the `api://<APP_ID>` identifier URI and requests v2.0 access tokens. The third creates the service principal, which makes the audience resolve in the tenant. Entra needs both the registration and the service principal before it issues tokens for the audience.